**Why signing in again fails to help when the disk is full**

Claude Code can't save a new login while the disk that holds its config directory has no room, so running `/login` is the wrong response to a full disk. Clear space on that disk first. Afterward, resend the message in your session, or rerun the `claude -p` command if a script hit the failure. The error that signals this condition starts with `Could not refresh your login: the disk that holds the Claude Code config directory (~/.claude by default), or your disk quota on it, is full`.